**"Agent loop" in Anthropic's August 2026 cache statistics**

An agent loop, in Anthropic's August 2026 statistics on prompt cache reads, is an organization-day (one organization's Claude API usage on one day) that meets four conditions:

- Its requests carry tool definitions and tool results.
- Its prompts hold 9 or more prior tool calls on average.
- Prompt caching was used.
- It made at least 10 such requests.

The Claude API has no conversation identifier, so Anthropic used these conditions as a stand-in for conversation length.